Splitting on newline characters seemed like the obvious way to separate records, so a developer at a laundry-pickup service did that with a downloaded block of Access Transparency log entries. The pieces came out mangled.

That block is an entry bundle from the transparency log (beta, Compliance API), read at `GET /v1/compliance/transparency_log/tile/entries/{index}`. It arrives as `application/octet-stream`, and the framing is length-based, as the C2SP tlog-tiles specification defines. Each leaf entry, meaning one logged event, is preceded by its length as a big-endian `uint16`. The parser should read two bytes, interpret them as that length, take that many bytes as one entry, and repeat until the data ends.

Everything else matches hash tiles, the log's blocks of hashes: entry bundles use the same addressing, the same partial form, the same caching, and the same errors.